`Deno.createHttpClient` builds the HTTP client that gives the Anthropic TypeScript SDK a proxy on Deno. Set the proxy address in `proxy.url`, then pass the result as `client` inside `fetchOptions`, the SDK's object for custom `fetch` options. On Deno, the SDK is imported from `npm:@anthropic-ai/sdk`.

```typescript
import Anthropic from "npm:@anthropic-ai/sdk";

const httpClient = Deno.createHttpClient({ proxy: { url: "http://localhost:8888" } });
const client = new Anthropic({
  fetchOptions: {
    client: httpClient
  }
});
```